# Command reference: `cma-server-admin` environment key subcommands

`cma-server-admin` ships at the top of the self-hosted Claude Managed Agents release archive. It replaces environment keys that you created yourself for your own workers. Those keys need it because the Helm charts renew only their own key.

## Shared flags

| Flag | Value |
| --- | --- |
| `-base-url` | The server's address. `http://127.0.0.1:8400` works while the port-forward is running. Another address at which you reach the server needs no port-forward. |
| `-env` | The environment's ID |
| `-key-file` | `-`, with the server API key piped in from `ANTHROPIC_API_KEY` |

## `mint-key`

This subcommand creates another key for the environment. It prints the key, and it writes the key's ID and expiry to standard error.

```bash
echo "$ANTHROPIC_API_KEY" | ./cma-server-admin mint-key \
  -base-url http://127.0.0.1:8400 -env env_01595EKxaaTTGwwY3kyXdtbs -key-file -
```

Give the new key to every process that polls, as `ANTHROPIC_ENVIRONMENT_KEY`, and restart each process.

## `list-keys`

Use it to find the ID of the key that you're retiring. It takes the same three flags.

```bash
echo "$ANTHROPIC_API_KEY" | ./cma-server-admin list-keys \
  -base-url http://127.0.0.1:8400 -env env_01595EKxaaTTGwwY3kyXdtbs -key-file -
```

## `revoke-key`

It adds one flag, `-key-id`, which names the key to revoke.

```bash
echo "$ANTHROPIC_API_KEY" | ./cma-server-admin revoke-key \
  -base-url http://127.0.0.1:8400 -env env_01595EKxaaTTGwwY3kyXdtbs \
  -key-id etok_01AbCdEfGhIjKlMnOpQrStUv -key-file -
```

**Warning:** Run it last, after every worker has left the old key. The server answers a revoked key with a `401` error, and the worker then gives up the session that it was serving.